For a role that must never write to environments on Claude Platform on AWS, count five kinds of write under `/v1/environments`: creating, updating, archiving, deleting and processing work items. The AWS IAM policy has to deny the action for each one. A deny on `aws-external-anthropic:Delete*` handles deletion but lets archiving through. The names to deny, in the same order, are `CreateEnvironment`, `UpdateEnvironment`, `ArchiveEnvironment`, `DeleteEnvironment` and `ProcessEnvironmentWork`.